A general counsel at a logistics company wants help keeping a register of the company's AI systems under the EU AI Act, and she asks what limits an assistant would respect before she lets her team rely on one. The `/ai-inventory` skill, part of the ai-governance-legal plugin in Anthropic's claude-for-legal GitHub repository, tracks each system's role (such as provider or deployer) and risk tier, and it sets four guardrails for Claude:

1. Never classify silently; the classification walk-through must be visible.
2. Keep `[verify]` tags in outputs.
3. Flag substantial modification, because modifying a system can change its role.
4. Don't declare obligations from a table.

These fit the skill's stated view that the inventory is a registry for the lawyer, and that the lawyer owns the obligation analysis.